A file object for upload is one of two forms that a Model Context Protocol (MCP) resource can take through the Anthropic SDK's client-side helpers, the other being a Claude API content block. To get the file form in Java or Ruby, call the plural-named `BetaMcp.mcpResourceFiles(resource)` or `Anthropic::Mcp.resource_to_files(resource)`. C# has `BetaMcp.ResourceToFile(resource)` and Go has `mcp.ResourceToFile(resource)`. PHP uses `BetaMcp::resourceToFile($resource)`, TypeScript uses `mcpResourceToFile(resource)`, and Python uses `mcp_resource_to_file(resource)`.